**Does the Java client protect against idle-connection drops?**

Partly. A network that closes quiet connections can make a Claude API request fail or time out without a response from Anthropic. The Anthropic Java SDK works against this by pinging the API periodically, which keeps the connection alive. That measure lessens the problem without removing it, so a developer whose request sets a large `maxTokens` should not count on the SDK's pings alone and should use streaming for that request.